How much does one tweak to Claude's reasoning allowance cost in caching? Mateo, who builds a screenplay-feedback chat, wanted real numbers before he let writers adjust it mid-conversation.

A measured conversation on Claude Sonnet 4.6 answers him. It used extended thinking, where `budget_tokens` sets a fixed thinking budget (deprecated on that model), and a prompt cache breakpoint in the first message. The first request had a budget of 4,000 and wrote 1,370 tokens to the cache, reading none. The second kept 4,000, read all 1,370 tokens, and wrote nothing. The third raised the budget to 8,000, read 0, and wrote 1,370 tokens again.

Mateo can see that repeating the budget gave a full cache hit and changing it forced a rewrite. A budget change can also make cached tools and system prompts miss.